Per-tool `configs` entries configure the web tools of Claude Managed Agents inside `agent_toolset_20260401`. Each entry names its tool in `type` and `name`, turns it on with `enabled`, and adds that tool's settings. Below, `web_search` gets an allow list and an approximate location, `web_fetch` gets a block list and a text cap, and `default_config` applies the `auto` permission policy.

```json
{
  "type": "agent_toolset_20260401",
  "default_config": { "permission_policy": { "type": "auto" } },
  "configs": [
    {
      "type": "web_search",
      "name": "web_search",
      "enabled": true,
      "allowed_domains": ["docs.example.com", "arxiv.org"],
      "user_location": { "type": "approximate", "country": "US", "timezone": "America/Los_Angeles" }
    },
    {
      "type": "web_fetch",
      "name": "web_fetch",
      "enabled": true,
      "blocked_domains": ["ads.example.com"],
      "max_content_tokens": 50000
    }
  ]
}
```